**A conversation at the whiteboard: why the batch ran and the count didn't**

Two engineers were looking at a support-ticket summarizer built on `claude-sonnet-5-6`, a model with preserved thinking. Their code had rewritten the `system` prompt of conversations that already held thinking blocks.

**Priya:** I counted tokens on the Claude API for one of these conversations and got a 400. The message was "Invalid `signature` in `thinking` block. The block is bound to a different conversation." I wasn't even generating anything.

**Marc:** Counting can still fail that way. A thinking block is checked against the content that came before it, which is the prefix check, and token counting on the Claude API applies it too. We changed the system prompt after Claude wrote those blocks.

**Priya:** But the same conversation went through Message Batches last night with no such error.

**Marc:** Did the item set `prefix_mismatch_behavior`?

**Priya:** No, we left it out.

**Marc:** Then it couldn't have received that 400. A batch item with the setting unset never does. The counting call has no such exemption.

**Priya:** So what happened to the blocks that failed?

**Marc:** The API drops them. I wouldn't promise that for every model, though, because some models can let invalid blocks through when the setting is unset.

**Priya:** A clean batch run told us nothing about our history, then. I would rather see those items fail.

**Marc:** Set `prefix_mismatch_behavior` to `"error"` on them. When a block fails the prefix check, that item resolves as `errored`.

**Priya:** And the real repair?

**Marc:** Make our code append-only, so that it adds new turns and leaves the content before a thinking block as it was.